When you send a message to Claude over plain HTTP without an SDK, the request states three things in its headers. It declares that the body is JSON, with `Content-Type: application/json`. It presents the API key, with `x-api-key: $ANTHROPIC_API_KEY`, where the value is read from a shell environment variable. It names the API version, with `anthropic-version: 2026-10-21`. The destination for a request with these headers is the Claude Messages API at `https://api.anthropic.com/v1/messages`.